**Publishing from a network share on macOS or Linux**

To let Claude publish an artifact from a file that sits on a network share, a macOS or Linux user of Claude Code changes the path by which the file is reached. Mount the share at a directory and point the publish at the file there; directories under `/Volumes` or `/mnt` are examples of suitable locations. What to avoid is a path with the host's name in it, the automount form like `/net/<host>/page.html`, which the Artifact tool refuses.